**Questions and answers: "Claude for Nonprofits: An Admin's Guide to Data Handling and AI Policy"**

**Who is this webinar for, and how is it offered?**
Anthropic offers it on demand for the person who administers a nonprofit's Claude settings.

**What should that admin be able to do with it?**
The stated aims are a written answer to "how does Claude handle our data?", a one-page AI use policy in place, and the confidence to invite staff.

**What does the policy template contain?**
It fits on one page and sets out which uses are encouraged, which are off-limits, and which need asking first.

**How long does the policy take?**
The webinar shows how to have it drafted and signed in a week. That process begins with an easier way of gathering staff input.

**Does the session help with bringing staff in?**
Yes. It covers the few steps that rollout requires, and it provides a short note that the admin can send to staff along with their invitation.

**Is sensitive information discussed?**
The session covers how to think about donor, client and health information.

**Does HIPAA-readiness apply on both Team and Enterprise?**
No. The webinar explains where HIPAA-readiness applies, which is on Enterprise only.